**The value `2026-10-21` in a Claude API revoke request**

The string `2026-10-21` appears among the headers of the example request that irreversibly revokes a Claude API key. It is the value given to `anthropic-version`, a header that Revoke API Key (`POST /v1/organizations/api_keys/{api_key_id}/revoke`) accepts as a string but does not require.

```bash
curl https://api.anthropic.com/v1/organizations/api_keys/$API_KEY_ID/revoke \
    -X POST \
    -H 'Content-Length: 0' \
    -H 'anthropic-version: 2026-10-21' \
    -H "Authorization: Bearer $ANTHROPIC_API_KEY"
```